**The API wants me to "continue the partial response." What is it asking for?**

*New to fallback credit on the Claude API. I resent my refused request unchanged with the token and got this error.*

```text
fallback_credit_token: this token must be redeemed by continuing the partial response (append the assistant content from the refusal)
```

Server tools ran before your request was refused, and that changes how the token is redeemed. Resending the original body alone won't work in this case. Take the assistant content that came back with the refusal, which is the partial response, and append it to the retry so that the response is continued. The error is a 400 `invalid_request_error`, and the feature is in beta under `fallback-credit-2026-07-01`.